A session budget's cap in Claude Managed Agents bounds new work and is not an exact stopping point. The platform compares consumed list cost (spend at public list rates) with the cap before every model request, and a request that crosses the cap is allowed to complete. The final figure can thus exceed the cap by at most one model request per running thread. Async tools are an exception to that bound: scripts and calls still open at the cap can continue, carrying the cost further past it.